# Editing review: a draft summary of Anthropic Interviewer data use

A writer drafted three sentences about Anthropic Interviewer, Anthropic's research survey tool, for sessions completed on or after March 23, 2026. Each one needs a correction.

**Draft:** "Interview data never leaves Anthropic."

**Correction:** Anthropic may share Study Participation Data (the interview responses plus survey or study metadata, associated account data and participation metadata) with select third parties. External researchers and journalists are examples. The sharing supports open research and informs public understanding, and it is consistent with the choices a participant makes during a session, where applicable.

**Draft:** "Only the interview answers are used for research."

**Correction:** Both a participant's responses and their account information may be used for research and improvements.

**Draft:** "Responses are always studied apart from how the participant uses Claude."

**Correction:** Interview responses may be combined with aggregated, privacy-preserving summaries of the participant's Claude usage data. Anthropic does this to better understand how the perspectives shared in interviews relate to the ways people use Claude. Automated techniques carry out the analysis by grouping related responses together. The rewrite should keep the words "aggregated" and "privacy-preserving", because they describe the form in which usage data is combined.

**Missing item:** The draft gives readers nowhere to go for more detail. It should name the Supplemental Anthropic Interviewer Privacy Policy, which explains further how Anthropic handles Study Participation Data.